**Checking your Claude service from the Google Cloud console**

To find out whether your company's Claude access is run by Google or by Anthropic, open the Google Cloud console and note where Claude appears. An option labeled Anthropic managed means the Anthropic managed service. Claude models listed as individual cards mean the Google managed service, and the console area that holds those cards is called Model Garden. The result matters because the two services have different setup steps.